Monday morning brings a litigation paralegal three tasks from the attorney she supports: size up a court-issued request for documents that arrived on Friday, get preservation notices out to employees, and chase the law firms handling the company's cases for news.

In Anthropic's Claude for Legal repository, the litigation-legal plugin has a command for each. `/litigation-legal:subpoena-triage` triages a subpoena for scope, burden, privilege and plan. `/litigation-legal:legal-hold` manages legal holds through four actions: issue, refresh, release or report. She would issue a hold now and could refresh, release or report on it later with the same command. `/litigation-legal:oc-status` handles the weekly status-request emails to outside counsel.

Her supervising attorney still reviews the results. Every output from these plugins is a draft for attorney review, built with conservative defaults on privilege and explicit gates before anything is sent.